**Q: We have six developers who all work at the same time. Can I run one big self-hosted Claude Code runner with `--capacity` set high and let everybody share it?**

No. A runner in a Claude Code self-hosted environment (public beta on Team and Enterprise plans, off by default) serves one owner at a time. The first session it picks up locks it to that session's owner, such as the user who started it. From then on it runs up to `--capacity` concurrent sessions for that owner only, so raising the value doesn't let other developers in.

Size the fleet by owners instead. The minimum is the number of owners you expect to be active at once, so six simultaneous developers need at least six runners. Claude Tag agents count as owners too, so add the active ones.